Lucia's clinic-scheduling tool adds a new therapist to Zoom and tries to book that therapist's first appointment a moment later. The booking fails as though the therapist did not exist.

The status code is 404 Not Found. According to the Zoom plugin's "User and Meeting Creation Chain" guide, this error means that the user is not active or not found. The fix is to wait for activation or to verify the user ID. The guide's `createMeetingForUser` function reports both causes in one message:

```javascript
if (error.response?.status === 404) {
  throw new Error(`User ${userId} not found or not active`);
}
```

Lucia first confirms that she passed the ID returned by `POST /users`. If the ID is right, she waits, either by polling `GET /users/{userId}` until `status` is `"active"` or by listening for the `user.activated` webhook.